# Design note: what an MCP server returns for `prompts/get`

**Scope.** This note covers the server side of the `prompts/get` method in Model Context Protocol (MCP) version 2026-07-28, which clients call to obtain a prompt.

**Envelope.** On success the server sends a `GetPromptResultResponse` made of `jsonrpc: "2.0"`, an `id` and a `result`. The server chooses between two result types. It returns `GetPromptResult` to deliver the prompt, or `InputRequiredResult` to signal that more input is needed before the request can be completed.

**Fields of `GetPromptResult`.**

| Field | Type | Required |
|---|---|---|
| `resultType` | `string` | yes |
| `messages` | `PromptMessage[]` | yes |
| `description` | `string` | no |
| `_meta` | `ResultMetaObject` | no |

The type also permits additional keys.

**Always send `resultType`.** Clients use it to decide how to parse the result object, and a server implementing 2026-07-28 MUST include it. Clients MUST read an absent `resultType` as `"complete"` when the result comes from a server on an earlier protocol version, but that backward compatibility rule does not excuse a 2026-07-28 server from sending the field.

**Messages.** A `PromptMessage` describes one message returned as part of a prompt, and needs both a `role` (type `Role`) and a `content` (type `ContentBlock`). It is close to `SamplingMessage`, but it additionally supports embedding resources from the MCP server, so a prompt can include one of the server's resources.

**Reference output.** A code review prompt yields one `user` message with text content:

```json
{
  "resultType": "complete",
  "description": "Code review prompt",
  "messages": [
    {
      "role": "user",
      "content": {
        "type": "text",
        "text": "Please review this Python code:\ndef hello():\n    print('world')"
      }
    }
  ]
}
```

Removing `description` would leave this result valid. Removing `messages` or `resultType` would not.